Cash from operations (CFO), in the 3-statement-model skill's formula reference in anthropics/financial-services, begins with Net Income from the income statement (IS). It adds depreciation and amortization and stock-based compensation, subtracts the changes in the deferred tax asset, receivables (AR) and inventory, and adds the change in payables (AP). The last three changes come from the working capital (WC) schedule, and a rising deferred tax asset counts as a use of cash.

```
CASH FROM OPERATIONS (CFO)
  Net Income (LINK: IS)
  + D&A (LINK: DA schedule)
  + Stock-Based Compensation (SBC) (LINK: IS or Assumptions)
  - ΔDTA (Deferred Tax Asset) (LINK: NOL schedule; increase in DTA = use of cash)
  - ΔAR (LINK: WC)
  - ΔInventory (LINK: WC)
  + ΔAP (LINK: WC)
  = CFO
```